Someone who wants a Claude Platform workspace's data encrypted under the organization's own key has to hold the Organization Admin role to set that up. The work happens in the Claude Console, and it is repeated for every workspace that will use the key. What the admin attaches is the customer-managed key (CMEK), held in AWS KMS, Google Cloud KMS or Azure Key Vault.